**Timeline of one run: `main()` in the Zoom plugin's Windows Video SDK example**

This sequence traces the `main()` function of the "Session Join Pattern" program, a C++ example in the partner-built Zoom plugin of Anthropic's knowledge-work-plugins repository.

**Start.** `CoInitialize(NULL)` runs before anything else. The example's stated reason is that COM is required for some SDK features.

**Configuration.** The program reads `config.json`. It takes `jwt` and `session_name` directly. A missing `password` becomes an empty string, and a missing `user_name` becomes "Bot". If the file cannot be opened, `main()` returns 1.

**Initialization.** The Zoom Video SDK receives its settings in a `ZoomVideoSDKInitParams` struct. The `domain` is `L"https://zoom.us"`, logging is on through `enableLog = true`, and `logFilePrefix` is `L"zoom_video_sdk"`. Three fields share the value `ZoomVideoSDKRawDataMemoryModeHeap`: `videoRawDataMemoryMode`, `shareRawDataMemoryMode` and `audioRawDataMemoryMode`.

**Join.** The program asks to join the session. On failure it cleans up and returns 1.

**Message loop.** Most of the run is spent processing Windows messages, without which the SDK's callbacks never fire. The loop ends when an exit flag is set, either by a `WM_QUIT` message or by the `onSessionLeave()` callback.

**Cleanup.** Four actions follow in order:

1. `leaveSession(false)` is called, but only if the program is still in a session.
2. `cleanup()` is called on the SDK object.
3. `DestroyZoomVideoSDKObj()` destroys the object.
4. The SDK pointer is set to null.

**End.** `CoUninitialize()` balances the opening COM call. The program prints "Exited cleanly" and returns 0.